Before a client call, a service associate needs the fees and recent distributions for a particular share class of a Franklin Templeton fund. In Claude for Financial Advisors, Anthropic's suite of connectors and skills, the Franklin Templeton connector provides publicly approved fund and share-class information in Claude. This includes performance, fees, NAV, holdings, distributions and fund documents, along with Franklin Templeton's published market and investment insights. The associate can look up the fees and distributions there. Her manager, meanwhile, wants input on running the practice as well as on portfolios. The Invesco for Advisors connector, part of the same suite, brings portfolio intelligence and practice management insights into Claude. Both are connectors, the component that lets Claude access providers such as asset managers.